Data residency, the Claude Platform feature that provides geographic controls over where inference runs and where data is stored, has stable status. It is eligible for zero data retention (ZDR), though restrictions apply to Covered Models. The feature is stable on the Claude API, on Claude Platform on AWS, and on Claude Models on Google Cloud (Anthropic managed).